A Claude API JSON object whose `type` is `"telemetry_destination"` describes an OpenTelemetry export target. In the sample 200 reply it carries an `id`, a `display_name` and an `endpoint_url`, the timestamps `created_at` and `updated_at`, a string array called `header_names`, and four nested objects: `delivery_health`, `state`, `traces` and `workspaces`. That reply comes from the beta Retrieve a Telemetry Destination endpoint at `GET /v1/organizations/telemetry_destinations/{destination_id}`.